**`wait` and validating its range**

`wait` pauses for the number of seconds given in `duration`, which may be 0 to 30. It is a timing member of the Claude API's browser use tool (`browser_toolset_20260801`), and `hold_key` uses the identical range. A four-second pause has this input:

```json
{ "duration": 4 }
```

The range is communicated to Claude but not enforced by the API. Your executor, the code that runs each call against your browser, should therefore validate `duration` before it starts the pause.